**Why one Claude connector does not predict another**

Finding out what Claude can do with a creative application starts with asking which application it is. A natural-language way into a Python API comes with Blender, and more than 50 tools across Creative Cloud apps come with Adobe for creativity. No single function is common to the group, which also includes Ableton, Affinity by Canva, Autodesk Fusion, Resolume Arena and Wire, SketchUp, and Splice. Anthropic describes the behavior of each of these links, Claude's creative-tool connectors, as depending on the tool it connects to.